**If I contribute to Anthropic's k12-teacher-skills repo, am I on the hook to keep supporting my changes afterward?**

No. Section 6, "Support and Warranties," of the project's Individual Contributor License Agreement (CLA) v2.2 says you are not expected to provide support for your Contributions, except to the extent you want to. A Contribution is any original work of authorship, including changes to existing work, that you intentionally submit to Anthropic, PBC for inclusion in, or documentation of, its products. If you do want to help, the terms are yours to pick: the agreement states, "You may provide support for free, for a fee, or not at all."